**Why billed spend can be below the cap a session stopped at**

An organization that has negotiated discounts may see a Claude Managed Agents (beta) session pause at its spend cap while the amount actually billed for it is smaller. This happens because the cap is measured in public list prices instead of contracted prices. The quantity being compared is called list cost, and the session budget triggers when that list-price total reaches the cap, whatever discount applies to the bill.